To update the credentials of a sandboxed game-testing agent, a developer opens the existing file and overwrites it in place, then wonders what the agent sees if it reads mid-write. The file holds a studio's OAuth access token from Linked billing, a beta feature of Claude Platform OAuth.

The safe method writes a new file with mode `0600` and renames it over the old one, so the agent never reads half a file. This Python function runs in the sandbox as the agent's user:

```python
import json
import os
import tempfile
from pathlib import Path


def write_credentials_file(
    config_dir: Path, profile: str, token: str, expires_at: int
) -> None:
    credentials_dir = config_dir / "credentials"
    credentials_dir.mkdir(mode=0o700, parents=True, exist_ok=True)
    body = {"type": "oauth_token", "access_token": token, "expires_at": expires_at}
    handle, temporary_path = tempfile.mkstemp(dir=credentials_dir)  # mode 0600
    with os.fdopen(handle, "w") as temporary_file:
        json.dump(body, temporary_file)
    os.replace(temporary_path, credentials_dir / f"{profile}.json")
```

`tempfile.mkstemp` creates the temporary file in the same directory, `json.dump` fills it, and `os.replace` swaps it in once it is complete.